# Questions and answers: input rules and result limits in the Messages API browser toolset

These answers cover three actions from the browser toolset in the Claude Messages API: `read_network`, `file_upload` and `zoom`.

**Why might `read_network` return nothing?**
The action reports only requests recorded since the driver attached to the tab and since the previous read. If the tab predates the attach, an empty result is not evidence that it had no traffic. When there are entries, each takes one line and gives the method, URL, status, MIME type and timing. The input type, `BrowserReadNetworkInput`, has an optional `tab_id`.

**Can `file_upload` be aimed at a coordinate?**
No. Its `target` must be a `BrowserRefTarget`, an element reference. The action sets that file-input element's value to one or more files.

**Both `paths` and `document_ids` are optional. Can both be left out?**
No. At least one of the two is required, and whichever array of strings is supplied needs a minimum of 1 item.

**What is the difference between them?**
Entries in `paths` are locations on the filesystem of the browser executor. Entries in `document_ids` refer to files that the harness has staged, and they exist for deployments in which the executor cannot read the caller's filesystem.

**What does `zoom` expect?**
It expects a `region` array of four numbers, no more and no fewer, written as [x0, y0, x1, y1]:

```json
{ "region": [0, 0, 200, 120] }
```

Those numbers are viewport pixels, the same space that a full screenshot uses. The result is a crop of that region, scaled up for a closer look at small icons, buttons or text.